The progress screen of a museum audio-guide translator turns red as soon as the French worker stops for lack of funds. Seconds later, the Japanese worker delivers another finished paragraph, and the developer suspects that the spending limit leaked.

This is expected behavior for session budgets in Claude Managed Agents (beta). A session budget is a hard dollar ceiling shared by every thread in a multiagent session, and the platform stops issuing new model requests once the session's list cost (its consumption priced at public list rates) reaches it. Threads don't halt in unison. Each pauses independently, so the French thread can already sit at `budget_reached` while the Japanese thread completes the request that it had in flight.

The progress screen should therefore treat the first thread-level `budget_reached` as one thread pausing and keep accepting output from the others. In-flight requests finish, so the final list cost can land a fraction past the budget.